**Headers on a Claude Tag Create Bundle Domain request**

Create Bundle Domain, the beta Claude API endpoint that adds an allow or block network rule to a Claude Tag Bundle, is shown in Anthropic's curl example with four headers:

```bash
-H 'Content-Type: application/json' \
-H 'anthropic-version: 2026-10-21' \
-H 'anthropic-beta: experimental-claude-tag-2026-10-21' \
-H "Authorization: Bearer $ANTHROPIC_API_KEY"
```

The first declares a JSON body, the second gives the API version, the third names the Claude Tag beta, and the fourth carries the API key. The endpoint lists `anthropic-version` and `anthropic-beta` as optional headers, and the example includes both.